**One piece of content, several audiences**

A writer sometimes has a single piece of content and needs it to work on several platforms and for several audiences. Claude can take that one original and produce multiple formats from it, each suited to where it will appear and who will read it. Claude Academy files this use under "Try a task" with the title "Adapt content across platforms."